Kenji, a backend developer, has uploaded his team's packaged modeling method and holds its ID. He now has to write the call that puts it to work and is unsure which method, tool and flags go together.

His upload is a custom skill, and the Claude Cookbook notebook "Building custom Skills for Claude" (October 15, 2025) shows the full request in the Python SDK. It goes through the beta messages method, includes the code execution tool and passes three betas:

```python
response = client.beta.messages.create(
    model=MODEL,
    max_tokens=4096,
    container={
        "skills": [
            {"type": "custom", "skill_id": modeling_skill_id, "version": "latest"},
            {"type": "anthropic", "skill_id": "xlsx", "version": "latest"},
        ]
    },
    tools=[{"type": "code_execution_20250825", "name": "code_execution"}],
    messages=[{"role": "user", "content": dcf_test_prompt}],
    betas=[
        "code-execution-2025-08-25",
        "files-api-2025-04-14",
        "skills-2025-10-02",
    ],
)
```

This discounted cash flow (DCF) example sets `max_tokens=4096`. In the notebook, `MODEL` comes from the `ANTHROPIC_MODEL` environment variable and defaults to `claude-sonnet-5-5`.